Teachers in a school district use a staff assistant in two ways. Between classes they ask it to reword a parent email or outline a quiz. Some evenings they hand it a larger job, comparing curriculum frameworks across many documents, and go home. The developer wonders whether one setting should serve both.

On Claude Fable 5.2, the effort level, which sets how much the model thinks and how long a turn takes, maps onto this split. `medium` suits chat, everyday knowledge work and interactive coding, which covers the emails and quizzes. `high` suits research, agentic work, hard coding and long unattended runs, which covers the evening comparison.

Time is the trade-off: Claude Fable 5.2 turns take noticeably longer to finish at `high` than at `medium`. A teacher waiting between bells notices that delay, while an overnight job does not.